The prototype works: a landscaping firm's server receives staff requests to Claude and answers yes or no. Before rollout, the developer asks what separates it from something fit for production.

For Inference hooks, available only to Claude Enterprise organizations, a production AI security server makes four design choices beyond the wire protocol:

- **Deduplicate on `webhook-id`.** The header is unique per delivery, equals the body's `request_id`, and is reused by a connection-failure retry.
- **Record verdicts with their `reference_id`.** Each denial's `inference_hooks_request_denied` activity in the Activity Feed carries it, so denials join to local records.
- **Archive with an always-allow server, if capture is the goal.** Return `{"action": "allow"}` unconditionally and persist the frame after responding, as an alternative to polling the Compliance API.
- **Write `deny_reason` for the end user.** It is shown to the blocked person, truncated at 500 characters, and should say what to change.